Before adding instructions for clearer reports to a Claude Fable 5.2 system prompt, look at what the prompt already says about writing. Claude Fable 5.2 sticks closely to such directions, so a strict cap like "one instruction per sentence, in 20 words or fewer" may leave its text reading in a choppy way. Any of these writing style rules that has outlived its purpose should be deleted first, and the new report guidance added afterward.